Verification comes before copying when you want the MCP tunnel stack in Claude Enterprise to run from your own registry. First check the release where it is published, at its public addresses. The last step is configuring the deployment to use your copies. Between the two sits the copy itself, which must be made by digest with a tool that preserves the digest, and `crane copy` is one such tool.